**`log_keys` timing for a key added beside the current one**

`log_keys`, the array of verifier keys from `GET /v1/compliance/transparency_log/keys`, lists an added key only after that key starts signing. An added key is one that Anthropic introduces beside the current signing key of the Access Transparency transparency log (beta, Compliance API). It differs from a rotation, where the new key replaces the old one and, when the rotation is planned, shows up in `log_keys` before signing any checkpoint.